**Am I correct that Claude's label blocking is only as good as the labels on our documents?**

That's correct. The beta feature on Claude Enterprise plans that stops Claude from reading Microsoft 365 files and email with chosen Microsoft Purview sensitivity labels depends on the labels that Microsoft and the document report. Content with no label, or with the wrong label, may not be blocked. For that reason Anthropic's November 18, 2026 announcement says that label blocking "supplements, and does not replace, your organization's own data protection controls," and describes the block as best-effort.